A visual effects studio's internal portal displays strings beginning with `user_` next to each signed-off security item from Claude Enterprise. The IT team wants to see human names there.

In the response of the Compliance API Security posture endpoint (`GET /v1/compliance/organizations/{organization_id}/security_posture`), an attestation's `attested_by` object identifies the person by user ID alone. It carries `type`, always `user_actor`, and `user_id`, with no name or email address. The List organization users endpoint supplies the name and email address of each current member, so the portal can look up each ID there; that list covers current members only.

The same `user_id` appears as the `actor`'s `user_id` on the attestation activity, which lets the portal match a result to the recorded event. `attested_by` is filled only for a key holding `read:compliance_user_data` together with `read:compliance_org_data`, or holding `read:org_audit`.